An agent that echoes Claude's thinking blocks into each following request cannot slice its history at just any index when it summarizes the early part. If its model has preserved thinking, the location of the slice is governed by one of the conditions for kept thinking, and the thinking in the verbatim tail is valid only while those conditions hold. Developers meet this constraint in keep-tail compaction, which is in beta on select models through the Claude Messages API and leaves the choice of cut point to the application, with no parameter for it.